**A tenant wonders what an assistant learned from her draft**

Marisol manages her own small rental and spent an evening asking an AI assistant to help word a letter to a tenant who was behind on rent. Afterward she realized that she had typed in names, amounts and a few personal remarks, and she wanted to understand what the AI now actually knew. She had a few minutes and no wish to read a long technical explanation.

Claude Academy has a short video tutorial made for that question, titled "What does AI know about me?". It runs 5 minutes and takes up exactly what Marisol was asking: when a person gives an AI details, what does it actually know? She can watch it at academy.claude.com/tutorials/what-does-ai-know-about-me. For broader background, the tutorial points viewers to "How AI works".